# Worked Example: Erratic Events in a Linux Meeting SDK Integration

Suppose a developer has embedded the Zoom Meeting SDK in a Linux app. The app joins meetings, but some actions happen twice and some events seem to go unnoticed. The developer turns to the Meeting SDK Linux preflight runbook in the Zoom plugin, a Claude plugin kept in Anthropic's knowledge-work-plugins repository.

**Naming the symptom.** The runbook's decision tree has a branch for random event behavior. It gives two causes: listeners attached multiple times, and listeners detached too early.

**Checking when listeners are attached.** In the runbook's lifecycle, event handlers are registered in the first stage, along with SDK initialization. Authenticating the SDK session or token comes second, joining or starting the meeting or webinar with role-appropriate credentials comes third, and handling in-meeting events and network/media state updates comes fourth. The developer compares the app's code with this sequence and looks for any handler that is registered again later.

**Checking the handlers themselves.** Callback, promise and event handlers should be idempotent, so that a repeated call does not produce a duplicate action. The runbook also asks for explicit handling of reconnect and waiting-room transitions, and for meeting or session state changes to be correlated with participant identity and role.

**Checking when listeners are removed.** The cleanup guidance places the removal of listeners and subscriptions during component or app teardown, so the developer looks for removals that happen sooner. The same step calls for leaving the meeting and releasing SDK resources cleanly. Before shipping the fix as a release update, the developer re-checks Zoom's quarterly version enforcement windows, as the runbook advises.